Three crews at a landscaping company request planting plans from the same agent around eight each morning, and all three runs use one shared set of saved soil notes. The developer assumed each run would get a disk area to itself.

Anthropic's sample webhook handler for Claude Managed Agents self-hosted workers (beta on the Claude API and Claude Platform on AWS) doesn't separate them. Every claimed work item runs in one process, and items from separate webhook deliveries run at the same time. The sessions therefore share a filesystem, `/workspace` and `/mnt/memory` included.

Because these sessions attach the same memory store, the developer has to plan how to isolate them. For stronger isolation in general, Managed Agents supports a sandbox-per-session pattern, in which a poller launches a fresh sandbox with a fresh filesystem for each claimed session. The Python, TypeScript, and Go SDKs and the `ant` CLI support it.